Without workspaces, a platform needs something else to tie a refusal's credit to. For Claude on Amazon Bedrock, on its bedrock-runtime variant, and on the Google managed form of Claude Models on Google Cloud, that something is the identity of the caller. Keep this in mind when designing which identity sends a retry to the second model. The value in question is the `fallback_credit_token` from fallback credit, a Messages API beta.